Between client calls, the only developer at a landscape-design firm has about an hour to get an autonomous plant-list checker started. He already works in Claude Code and would rather not assemble the pieces from scratch.

The feature he wants is Claude Managed Agents, in beta, and Claude Code can set up the agent for him. He types this command in Claude Code:

```text
/claude-api managed-agents-onboard
```

Should he prefer to build it by hand later, the work has four stages in this order:

1. Create an agent, which defines the model, system prompt and tools.
2. Set up an environment, the configuration for where sessions run.
3. Start a session, a running instance of the agent working on a task.
4. Stream the agent's responses.